**A sidebar of everything the agent kicked off**

Marguerite wants her web IDE to list the shell commands and helper agents that Claude launches, each with its own icon. Her app uses the TypeScript Agent SDK, where `SDKTaskStartedMessage` (`type: "system"`, `subtype: "task_started"`) announces that a task has begun.

Four data fields are always there: `task_id`, `description`, `uuid` and `session_id`. The optional ones are `run_id`, `tool_use_id`, `subagent_type`, `task_type`, `is_backgrounded`, `spawn_depth`, `parent_task_id`, `workflow_name`, `prompt` and `ambient`. For the icon she reads `task_type`, whose values include `"local_bash"` for Bash commands and Monitor watches, `"local_agent"` for subagents, `"mcp_task"` for background MCP tool calls, and `"remote_agent"`. Because the field is optional, she needs a fallback.

```typescript
if (message.type === "system" && message.subtype === "task_started") {
  console.log(message.task_id, message.task_type ?? "task", message.description);
}
```